A chess coaching app on `claude-opus-5-6` streams engine analysis of a student's game to Claude in stages. The evaluation of the last move went out in an interim report, and then the engine exited with nothing more to print.

Under async tools on the Claude Messages API, that report was a running result, a `tool_result` with `"status": "running"`, so the call still reads as in progress. It needs a final result, and a brief sentence serves better than a blank one:

```json
{
  "type": "tool_result",
  "tool_use_id": "toolu_01",
  "content": "Job 12 has finished."
}
```

A final result doesn't need a `status`. The API does accept a `completed` result with no `content`, but Claude might then call `wait`, its tool for pausing until a result arrives, expecting more output. After the final result, send nothing further for that call.